`headers_wo_version` is a number argument on `anthropic_beta_telemetry_destination`, the Anthropic Terraform provider's OpenTelemetry destination resource. It can be set to any number and is not itself sent to the API. To add, change or remove a request header, edit `headers_wo` in the configuration and also change `headers_wo_version`. With a placeholder header value and a version that was previously 1, the edit looks like this:

```terraform
headers_wo         = { authorization = "..." }
headers_wo_version = 2
```

The provider then sends every configured header in place and removes the others.